**I have the `developer` role in our Claude API organization. Can I manage our organization webhooks from the Console's Webhooks page?**

Managing them in the Claude Console takes the `admin` organization role. Someone with that role can open the **Organization** tab of the Webhooks page at platform.claude.com/settings/webhooks and use it instead of the Admin API. It handles endpoints for two event groups: encryption key events and customer-owned storage events.

The page displays the signing secret only once, at the moment an endpoint is created or its secret is replaced, so the admin should copy it then. With the `developer` role, you can still list and get endpoints through the Admin API, for example with a personal key scoped to the organization. Organization webhooks are in beta.